Logs from a warehouse operations assistant show that Claude's replies arrive quickly, yet tasks crawl. The gaps sit between Claude API calls, while the application checks stock, carrier rates and weather one at a time.

For slow tools, the fixes are mostly in the agent loop. The developer runs independent read-only calls concurrently and starts each one as it finishes streaming. Repeated calls get cached, and every slow tool gets a timeout. The warehouse's custom route-planning tool takes minutes, which is the case for async tools on the Claude API.

These levers call for care, or should be skipped, when a tool has side effects or must run in a set order. Reserving stock and then booking a truck is such a pair. With async tools, safe handling of tool output needs attention in that case. Near-instant tools, such as a unit converter, are also ones to skip.